**Q: What should our offboarding checklist say about scheduled deployments on self-hosted Claude Managed Agents?**

It should say to archive them, because they keep starting sessions in a person's name after that person leaves or loses their role. An administrator stops them permanently like this:

1. Look up the person's subject in your identity provider. That's the `sub` claim, unless you set `subject_claim` to a different one.
2. List scheduled deployments with the percent-encoded subject in `created_by_ids[]`, sending both the `managed-agents-2026-04-01` and `self-hosted-2026-12-01` betas. Otherwise the server lists everyone's.
3. Verify that every result names that person as creator.
4. Archive each one.

Use the same checklist for role removals as for departures.